When Anthropic has verified the identity of a plugin's developer, the Claude marketplace on claude.com marks the plugin's developer tier as "Verified." The marketplace explains the tier this way: "Verified plugins come from developers whose identity Anthropic has verified." One plugin that shows this tier is ToolUniverse, whose listing displays Verified next to the developer tier field.